A museum-shop inventory agent can count stock, but the reorder tool answers with an `insufficient_scope` error asking for a purchasing permission. A developer proposes letting such requests through automatically and asks a colleague what could go wrong.

The field in question is `allowed_step_up_scopes`, part of an `agent_identity.wag.authorization_servers` entry for workload authorization grants in self-hosted Claude Managed Agents. It lists values beyond the credential's scope that an MCP server can request through that error, and it has no default.

The colleague's warning concerns reach. A listed value isn't reserved for the reorder tool or for the inventory agent. If the authorization server allows it, any MCP server under that entry can add the value to any agent's token, and no person approves the step. Before listing the purchasing value, the team should check every server that the entry's `urls` prefixes cover.